**The four choices of the Remote Control dropdown in Claude Desktop**

The **Use Remote Control from your phone and other devices** dropdown in Claude Desktop has four choices. Remote Control is what makes a local or SSH Claude Code session appear on your other devices.

- **Off**: new Desktop sessions don't connect, and Desktop doesn't offer your folders to other devices.
- **Only continue existing sessions**: new sessions connect, but folders aren't offered.
- **Only start new sessions**: new sessions don't connect, but folders are offered to other devices for new sessions.
- **Continue and start new sessions**: new sessions connect and folders are offered.